**Q: I'd like my consent dialog to say which server and tool are asking, but I see no tool name on the elicitation event in Bedrock Managed Agents. Where is it?**

In the beta Managed Agents API on Amazon Bedrock, an `agent.mcp_elicitation` event gives you the server directly and the tool by reference. `mcp_server_name` is the MCP server that asks; it names an entry of `mcp_servers` on the agent whose thread made the call. `mcp_tool_use_id` is the id of the waiting call's `agent.mcp_tool_use` event, and that event has the tool's name.

If a child thread made the call, the `agent.mcp_tool_use` event may be in the child's stream and missing from the primary one. The primary copy's `session_thread_id` tells you which thread to look in.